**Evals as the replacement for stage-gate QA**

Evals, in Anthropic's AI-native SDLC playbook, are "the AI-native equivalent of stage-gate QA." In practice the term means a suite that runs whenever the agent's configuration changes. After a new model is swapped in or a prompt is rewritten, the suite reports whether the agent still does the work to the same standard. The playbook notes that, depending on the use case, some teams may prefer to run the evals offline on a set cadence and skip running them on every change.